**Making sure the model gets the skill the user approved**

What a user approves from a skills listing should be what reaches the model. To enforce that, an MCP host holding an entry from `skills/list` or `skills/get` parses the YAML header of the fetched `SKILL.md` and matches every field against the entry's `frontmatter`. A single difference is as serious as a failed SHA-256 digest check, and the skill is not loaded. Skills with `"resources": "dynamic"`, which cannot be digest-verified, face the same test as those with a `resources` array. SEP-2640, the Model Context Protocol Skills Extension proposal (created 2026-04-23, Final), makes this field-by-field frontmatter comparison a MUST.